# Lookup table: getting data out of a reply in the Anthropic Rust SDK

The method for reading a Claude reply in the Anthropic Rust SDK (beta) depends on how the request was sent and how it ended.

| Situation | What to call |
|---|---|
| Text arriving on a stream | `event.text_delta()` |
| Stream finished | `stream.final_message().await?` |
| Claude asked for a tool | `reply.tool_uses()`, then `call.parse_input()?` |
| Structured output | `reply.parsed_output?` |
| API error | `error.kind()` |
| Response failed validation | `error.unvalidated::<Message>()` |

**Streams.** Loop with `while let Some(event) = stream.try_next().await?` and print whatever `text_delta()` returns. If the stream was opened with `create_stream(params).accumulate()`, `final_message()` then supplies the full message, with `message.usage.output_tokens` inside it.

**Tool calls.** A `stop_reason` of `Some(StopReason::ToolUse)` means there are calls to answer. Parse each input into its Rust type and wrap the answer in `call.result(...)`. Extend the conversation with `params.add_message(reply).add_message(MessageParam::user(results))`, send `client.messages().create(&params).await?`, and repeat until the stop reason changes.

**Structured outputs.** With the `schemars` Cargo feature on, `client.messages().parse::<Order>(params).await?` requests JSON matching a type such as `Order` and deserializes it. The type must derive `serde::Deserialize` and `schemars::JsonSchema`.

**Failures.** A failed call yields a `CallError`. The `Api` variant covers errors from the API, such as a rate limit. The `Decode` variant means the response didn't match its type, and `unvalidated()` opens it for field-by-field reading.

```rust
match client.messages().create(params).await {
    Ok(message) => println!("{}", message.text()),
    Err(CallError::Api(error)) if error.kind() == ApiErrorKind::RateLimit => {
        eprintln!("Rate limited: {error}");
    }
    Err(CallError::Decode(error)) => {
        if let Some(message) = error.unvalidated::<Message>() {
            println!("{}", message.id()?);
        }
    }
    Err(error) => return Err(error.into()),
}
```